An interactive fiction game keeps replies brief by setting a small `max_tokens`. Sessions run for hundreds of turns, so the game lets the platform condense the conversation into a summary. Since the move from Claude Opus 5.5 to Claude Opus 5.6, some of those summaries stop partway and others are absent.

The feature involved is compaction, which is in beta. Claude Opus 5.6 writes longer compaction summaries than Claude Opus 5.5. With a low `max_tokens`, a summary can be cut off or missing, so a cap that was roomy enough on the older model may now be too tight.

The fix is to leave room for the summary by raising the cap on requests that use compaction. In the Java and PHP SDKs the field is `maxTokens`, and in C# and Go it is `MaxTokens`.